TwinMind's connector for Claude covers tasks as well as notes. According to the app's Claude marketplace listing, Claude can use the connector to retrieve tasks and action items, surfacing what was assigned to the user across all of their meetings. TwinMind itself is an AI meeting memory app that automatically captures and transcribes those meetings.